`output_schemas` is a `HashMap<String, Validator>` field on `MCPClient` in the Rust Model Context Protocol (MCP) tutorial client (2026-07-28). It is filled during `connect_to_server`. For each listed tool whose `output_schema` is present, the client compiles a validator with the `jsonschema` crate and stores it under the tool's name. Tools that declare no output schema are skipped, and a schema that fails to compile makes the connection method return an error.

```rust
for tool in &rmcp_tools {
    let Some(schema) = &tool.output_schema else {
        continue;
    };
    let schema = Value::Object(schema.as_ref().clone());
    let validator = Validator::new(&schema).with_context(|| {
        format!("Failed to compile output schema of tool {}", tool.name)
    })?;
    self.output_schemas.insert(tool.name.to_string(), validator);
}
```